**Q: We go through stacks of documents and need a record of what we checked. How much can CiteLLM take in one review, and what can we keep afterward?**

With CiteLLM, the PDF verification connector for Claude, one review can cover up to 20 PDFs and 100 answers at once, according to its listing in the Claude marketplace. During the review you approve or flag each answer individually. For the record afterward, CiteLLM describes two exports intended for an audit trail: a highlighted PDF and an evidence report. So a single pass can run from asking Claude questions across as many as 20 files, through marking each answer approved or flagged, to exporting the result.